Debug logging is off by default in Zoom Meeting SDK Web Component View, and the interface language starts as `'en-US'`. Both can be set when the embedded client is initialized with `client.init()`. To turn logging on, pass the boolean `debug`, whose default is `false`, as `true`. To set the UI language, pass a string as `language`. The partner-built Zoom plugin in Anthropic's knowledge-work-plugins repository groups the pair as display options.

```javascript
await client.init({ zoomAppRoot: element, debug: true });
```